**What does the `message-threads-2026-08-12` header in my coworker's pull request do?**

It opts the requests into message threads, a Messages API beta introduced on November 2, 2026. With a message thread, the API kept the conversation on the server, so each later request sent only the new messages. The benefit for long conversations and agent loops was smaller requests and a lower time to first token.

When reviewing the pull request, look at timing. A thread expired 5 minutes after its last request and was deleted no more than 1 hour after its last use, so a long pause between requests would outlast the thread. The beta was available on the Claude API, Claude Platform on AWS, Claude Models on Google Cloud (Anthropic managed), and Claude in Microsoft Foundry.